Suppose two Claude Managed Agents (beta) workloads run on Claude Models on Google Cloud (Anthropic managed), each in its own workspace but inside the same Google Cloud project. Access granted for one of those workspaces extends to the other as well. The cause is the scope of a Google Cloud IAM role, which reaches all workspaces in the project and is not limited to a single one.